**A green check mark that means too little**

A deployment script written by Hana, a site reliability engineer, prints "telemetry OK" every time, even on the day the company's trace receiver was switched off. The script calls the Claude API's telemetry destination test endpoint and checks only that the HTTP status is 200.

That check is the bug. `POST /v1/organizations/telemetry_destinations/{destination_id}/test` returns 200 whether or not the destination answered with a 2xx status, so a 200 does not show that the test span was delivered. The outcome is in the response body, in `result.type`:

- `success`: the destination answered with a 2xx status.
- `failure`: the span was not delivered, and `result.error` gives the reason.

Hana's script should parse the JSON body, pass only when `result.type` equals `success`, and print `result.error` otherwise.